**Lowering effort when an attempt runs out during thinking**

Lowering the effort level is the recovery step in Claude Code when an attempt reaches the limit while thinking is still under way. Effort is a level-based setting applied to the model in use, and here the remedy is to choose a level below the current one. Claude Code signals this situation with the following text, whether it runs in the CLI, the Desktop app or a cloud session:

```
The last attempt reached the limit while still thinking
```